A quality engineer is helping prepare a request for bids on a fastener that the plant ships into two customer programs, and each program attaches different quality clauses to the same part. She suggests combining them into one tidy list to keep the supplier package short. The supplier-quote-request skill, from the Claude for Manufacturing plugin in anthropics/claude-plugins-official, tells Claude not to do that. When quality clauses vary by customer program on the same part, Claude surfaces the variation so the people involved can see it, rather than merging the clauses. The skill's stated reason is that "merging fails in both directions." Its guidance on the clause list and program variation lives in the skill's `reference/quality-clauses.md` file.